**Should I strip old thinking blocks before a Claude fallback credit retry?**

*I'm switching models after a refusal. My instinct is to clean the first model's thinking blocks out of the conversation history. Good idea?*

Leave them where they are. In the Claude API's fallback credit beta, a retry on a fallback model redeems the token that came with a refusal, and that retry must not remove `thinking`, `redacted_thinking` or `connector_text` blocks from earlier turns. The API handles those blocks for you, so no cleanup step is needed on your side.

Keep in mind that `messages` is among the fields that must match the refused request. If your code filters the history by block type when it changes models, skip that filter for these three types on a retry that carries a token.